Kwame, a data analyst, sends spreadsheet questions to Claude through a script. He wants his log to show whether a sandbox for running code was involved in each answer, which one it was, and how long it will last.

The `container` field on a response from the beta Claude Messages API (`POST /v1/messages`) gives him this. It carries information about the container used in the request, and it is non-null if a container tool such as code execution was used. Because the field can be null, his script checks that first. When present, the object has three fields:

- `id`, the string identifier for the container used in this request
- `expires_at`, the time at which the container will expire, in date-time format
- `skills`, an array of the Skills loaded in the container, or null

Kwame logs `id` and `expires_at`, and handles a null `skills` value.